A web project that loads the Zoom Meeting SDK from the CDN gets only `ZoomMtg`, meaning the full-page Client View. To obtain `ZoomMtgEmbedded` and build a meeting from embeddable UI components, the project must use npm and run the following command:

```bash
npm install @zoom/meetingsdk
```

That route leads to Component View, which is the option recommended by the Meeting SDK web reference in the Zoom plugin for Claude.